For generative art to open at once in claude.ai artifacts or any browser without setup, all of its parts have to travel in a single file. The algorithm, the parameter controls and the interface are therefore embedded inline, external files are ruled out, and the only permitted import is p5.js from its CDN. Claude is given this packaging rule by algorithmic-art, a skill in Anthropic's anthropics/skills GitHub repository, which calls the resulting file a single, self-contained HTML artifact.